A file frame (`type: "file"`) is the Inference hooks request sent when a member of a Claude Enterprise organization uploads a file that a file check covers. It reaches the AI security server before the file is stored or gets to Claude, at the same endpoint and with the same headers and signature as other frames. One verdict decides that upload. File checks are in beta, only organizations with **Check files** on receive file frames, and **Test connection** doesn't send one.